`setup` and `cert-renew` are values of the `app.kubernetes.io/component` label on pods of the Claude Enterprise MCP tunnel Helm chart other than the tunnel pods. When the cluster has default-deny egress, you write rules for these pods yourself and select them by that label. Pods labeled `cert-renew` need DNS and the Kubernetes API server. Pods labeled `setup` need those two connections plus one more: `api.anthropic.com` on port 443, or your forward proxy.